When a user wants Claude Cowork to work directly with their systems, the route is to connect their tools. The user remains the one who controls permissions and access. The feature that provides this link is called connectors, and its setup is found under Customize → Connectors in Cowork. A product manager preparing to write a product requirements document (PRD) can do this during setup, since Cowork is more powerful with direct access to those systems.